Detailed information about one particular work item on the Claude platform is fetched by putting both the environment's ID and the work item's ID into the URL and sending a GET request. Within the beta Environments API, this lookup is the operation named Get Work Item, at the path below.

```
GET /v1/environments/{environment_id}/work/{work_id}
```